Jonas develops a tutoring app in Python and wants control over how Claude's reasoning is displayed in responses. His manager allows only features that have left the beta stage, and Jonas is unsure whether the control he read about qualifies. The app uses version 0.84.0 of the Anthropic Python SDK.

The control is the thinking display setting, and it meets the manager's rule. The Anthropic Python SDK made the thinking display setting generally available in version 0.85.0, released on 2026-03-16. The app's pin is one release short, so Jonas should move to at least 0.85.0. One later addition does not meet the rule as released: version 1.1.0 (2026-08-26) added the `updates` thinking display mode as a beta.